Counting how often each tool is used in a Claude Managed Agents session is possible from the event stream alone, since the agent's use of a tool arrives as an event that carries the tool's name. A Go program reads that name from `event.Name`. The type to match in the Anthropic Go SDK's beta sessions API is `anthropic.BetaManagedAgentsAgentToolUseEvent`.

```go
uses := map[string]int{}
for stream.Next() {
    switch event := stream.Current().AsAny().(type) {
    case anthropic.BetaManagedAgentsAgentToolUseEvent:
        uses[event.Name]++
    }
}
```